**It's my own server, so why not export the API key on it?**

*I've always put `ANTHROPIC_API_KEY` in the shell profile of every box. Someone said to skip that for the machine running my Claude Managed Agents self-hosted worker. Seems paranoid.*

The advice is right. In a self-hosted environment, the agent's tool execution (bash, file operations and code) happens on infrastructure you control, and setting `ANTHROPIC_API_KEY` on the worker host exposes that key to those tool calls. The key is scoped to your whole organization.

The worker has its own credential, the environment key, which you generate in the Console and supply as `ANTHROPIC_ENVIRONMENT_KEY`. Operations that do need the API key, such as the beta work-queue calls `stats` and `stop`, should be made from a different machine.